# Lecture notes: four variables in search result availability

Search results are `search_result` content blocks through which an application gives Claude its own text, labeled with a `source` and a `title`. Whether the feature fits a deployment depends on several variables, and they do not restrict it equally.

## Model

This variable imposes no limit on availability. Wherever a platform and an API are listed together for search results, the status is Available and the coverage is all models. Switching from `claude-sonnet-5-5` to `claude-haiku-5-5`, for instance, leaves the feature usable.

## Platform

Three platforms form a group with identical support: the Claude API, Claude Platform on AWS and Claude Models on Google Cloud (Anthropic managed). On each, search results work in the Messages API and in Managed Agents alike, with all models.

## API

Managed Agents narrows the options on cloud providers, and similar names make the distinction easy to miss:

| Cloud platform | Search results in Managed Agents |
| --- | --- |
| Claude Platform on AWS | Available |
| Amazon Bedrock | Not listed |
| Amazon Bedrock (bedrock-runtime) | Not listed |
| Claude Models on Google Cloud (Anthropic managed) | Available |
| Claude Models on Google Cloud (Google managed) | Not listed |
| Microsoft Foundry | Not listed |

The platforms marked "Not listed" offer search results through the Messages API.

## Data retention

Here the model matters again. Search results are eligible for zero data retention, but restrictions apply to Covered Models. "Available on all models" therefore describes where the feature runs, and it does not remove that restriction. The eligibility names one applicable endpoint: `/v1/messages` with a `search_results` source.